After a long session with Claude, Hana has a plan she likes for a search feature. She usually copies such plans into a personal notes app, where her reviewers never see them, and they end up judging her pull request with no record of what was intended.

In Claude Academy's AI-native SDLC playbook, the approved plan from Claude Code plan mode (the mode where Claude reads the codebase and writes a plan without changing anything) is committed as `plan.md`. Committing it does two jobs. The plan joins the audit trail, and the PR review play in Stage 5: Deploy checks the eventual diff against it. Hana's sequence is to finish iterating on the plan, commit the approved version as `plan.md`, and then accept the plan and let Claude implement it.